Files API requests on Claude Platform count against one limit for the whole organization. Five operations share it: upload, list, retrieve, download, and delete. The limit stands apart from the Messages API rate limits, which cover requests per minute (RPM), input tokens per minute (ITPM), and output tokens per minute (OTPM) for each model class.